**Briefing: the Redo plugin on the Claude marketplace**

Redo is a plugin listed on the Claude marketplace at claude.com/marketplace/plugins/redo. It is meant for merchants who have a Redo store, and its listing states its purpose in one line: "Manage returns, analytics and the rest of your Redo store from Claude." The listing carries an "Add to Claude" link.

**What the plugin includes**

The plugin has three parts. The first is a connector, also named Redo, which connects to mcp.getredo.com. The other two are skills, each of which comes with a "Use when" description of the merchant requests that it is meant for. They are named redo-analytics and redo-process-return.

**The analytics skill**

Of the two skills, redo-analytics is the one for a Redo merchant who asks for numbers about their store. Its description gives these examples of such numbers:

- return rates
- refunds
- exchanges
- top returned products
- trends over time
- a custom report

The list is introduced with "such as", so these items illustrate the kind of question that the skill covers and are not presented as a complete set. The same description also names three further things that a merchant may want to do, which are to save, to schedule or to export. A merchant who asks which products are returned most often, or how exchanges have changed over time, is making the kind of request that redo-analytics is described as serving.